**Adding egress object entries without typing JSON**

The `allowedEgressHosts` objects `{ "host": "*", "tools": ["WebFetch"] }` and `{ "host": "$packageManagers", "surfaces": ["claude", "code"] }`, which need Claude Desktop 20.3155.0 or later, can be added by clicking. When the list previously held a host or was set to empty and now holds only objects, `none.invalid` (matching no website) is added automatically. In Claude Desktop on third-party (3P), look in the in-app configuration window under **Capabilities** > **Allowed egress hosts**, or on the Enterprise Admin Console's **Capabilities** page but not in a permission policy, for **Public web pages (web fetch)** and **Package managers**.